The Early Reachability Audit in the Claude Security plugin for Claude Code produces a ranked audit inventory together with its findings, supported by proven traces. It does not produce gates or patches. The reason given is that much of the code it maps is in use, has to remain reachable early (before authentication, without victim interaction, or before a protocol transition), and can only be audited, not moved. What the inventory supplies is the order in which that audit effort should be spent.